Four tools appear in Oren's plan for a garden-planning assistant, and he wants to know which ones his Claude Max subscription's monthly API credits will pay for. He intends to try prompts in the playground in the Claude Console, call the Claude API for planting calendars, build a seed-ordering agent, and write all the code with Claude Code.

The API credits included with Claude Max, Ultra, and Team plans cover exactly four products: the Claude API, Claude Managed Agents, the Claude Agent SDK, and the playground. Oren's prompt experiments and API calls are therefore covered, and so is his agent, whether he builds it with Managed Agents or the Agent SDK. The usage has to happen in the Console organization linked to his plan.

His Claude Code sessions are not covered. Neither is extra usage in the Claude apps, or anything run on a cloud platform.